# Decision memo: repair the app or register a new one?

**Situation.** Our product offers Linked billing, the beta Claude API feature in which customers pay for our Claude usage through their own Claude organization. The operator service account, which bills linked customers, was archived. All billing as our app has stopped, and `auth.claude.com` refuses every code exchange until a new operator is set.

**Option A: delete the app and start over.** The Console reports that the service account no longer exists and shows **Delete app**. Deletion isn't required, though. Linked billing should also remain on one production app for as long as we offer it, since a connection works only with the app that the customer linked. Our separate test app is no substitute, because its connections, test users, status and operator service account are its own.

**Option B: give the app a new operator.** This is available as long as the default workspace is still active. Had it been archived too, the Console couldn't select a new service account and we would need Anthropic support.

**Decision: B.** Someone with the Admin or Billing role at every customer must link again, so we agree on a time with them first. Then:

1. Unlink each linked customer in the Console. The unlink endpoint is unusable here because it needs the archived account.
2. Create another service account and its federation rule, and make it a member of the default workspace.
3. On **Client authentication**, click **Change** under **Operator service account**, select it and click **Change service account**.
4. Have the back end authenticate as that account, then wait a few minutes.
5. Have each customer link again with their existing user profile, and store the new connection ID and OAuth tokens in place of the old ones.